**Q: I've been prompting for years and doubt that a list of guidelines changes much. Are there any measured results?**

Yes. In the Claude Academy course Claude with Google Cloud's Vertex AI, a meal planning prompt was tested before and after guidelines were added. Its evaluation score rose from 3.92 to 7.86, more than doubling. The prompt asked Claude for a one-day meal plan for an athlete that met their dietary restrictions. The added guidelines listed qualities the output should have, including "Show protein, fat, and carb amounts" and "List all portion sizes in grams". Those two scores come from testing that one prompt, and they show that the impact of being specific can be dramatic.